"Which address do I point it at, and how do I name the model?" asks an intern at a newspaper's data desk. She is writing a Go tool that lets reporters ask questions about the repositories behind the paper's charts.

The Anthropic Go SDK's example for Claude Managed Agents answers both. It creates an agent called "GitHub Assistant" and declares GitHub's MCP server (the service that supplies GitHub tools) under the name `github`:

```go
agent, err := client.Beta.Agents.New(ctx, anthropic.BetaAgentNewParams{
    Name:  "GitHub Assistant",
    Model: anthropic.BetaManagedAgentsModelConfigParams{ID: "claude-opus-5-6"},
    MCPServers: []anthropic.BetaManagedAgentsURLMCPServerParams{{
        Name: "github",
        URL:  "https://api.githubcopilot.com/mcp/",
    }},
    Tools: []anthropic.BetaAgentNewParamsToolUnion{
        {OfMCPToolset: &anthropic.BetaManagedAgentsMCPToolsetParams{MCPServerName: "github"}},
    },
})
```

The address is `https://api.githubcopilot.com/mcp/`. The model is a struct whose `ID` is `claude-opus-5-6`. She runs this once during setup, keeps the agent ID, and puts the GitHub credential in a vault that each session attaches.